`EVENT_SUBSCRIPTION` is message type 5 in the Zoom RTMS enum `RTMS_MESSAGE_TYPE`, and a client sends it to the server to subscribe to events or unsubscribe from them. Its neighbor `EVENT_UPDATE`, type 6, travels from server to client and carries an event notification. `CLIENT_READY_ACK`, type 7, goes from client to server and says that the client is ready to receive media. These definitions come from the RTMS data-types reference in the partner-built Zoom plugin for Claude.